At a logistics company, the head of a small data team is choosing a way to connect Claude to the firm's Snowflake account. Simple lookups are not her main concern. Her team wants to dig further into its shipping data, and before committing she needs to know whether the connection works with agents.

The Snowflake MCP server, which appears in the Claude marketplace under the name "Snowflake", supports Cortex Agents. Its marketplace listing ties that support to deeper analysis: "With support for Cortex Agents, the Snowflake MCP server empowers teams to unlock deep insights from their data." That benefit is the listing's own claim. Cortex Agents is also one of the two tools the listing names, next to Cortex Search. The team lead can bring the server into Claude by choosing Add to Claude on the Snowflake listing.